**Retention in Claude Tag**

Claude Tag retains channel memory and session transcripts from its work in Slack. Deleting a memory file doesn't delete transcripts, and no control deletes a single thread's transcript. The deletion controls that exist work on a whole workspace or a whole channel. Admins on the Team and Enterprise plans that offer Claude Tag should therefore treat what Claude can reach as the boundary to design.